Before adding an agent that writes pub-quiz rounds, a trivia app's developer drafts a ticket titled "move all file calls to the beta client". She has seen sample code full of `client.beta.files` and expects to rewrite her working TypeScript upload and download functions, which use `client.files`.

Most of that ticket can be dropped. For Claude Managed Agents (beta), uploading and downloading through the Files API work on `client.files` as well as on `client.beta.files`.

One call does go through the `beta` namespace: listing a session's files with the `scope_id` filter. That filter requires the `managed-agents-2026-04-01` header, and the list call uses `client.beta.files` only in order to pass it. The namespace does not add the header automatically, so she writes `client.beta.files.list({ scope_id: session.id, betas: ["managed-agents-2026-04-01"] })`, using `@anthropic-ai/sdk` 0.88.0 or newer.